*Hi all! I'm building a coding assistant on Claude Opus 5.6 with the Anthropic Python SDK. I keep reading that I can pick the token count where the conversation gets auto-summarized, but I can't work out what the call looks like. Help?*

That feature is threshold compaction, a Messages API beta, so the call goes through `client.beta.messages.create` with a beta flag. The token count sits in `trigger`, nested inside the `compact_20260112` edit:

```python
import anthropic

client = anthropic.Anthropic()
messages = [{"role": "user", "content": "Help me refactor my parser"}]

response = client.beta.messages.create(
    betas=["compact-2026-01-12"],
    model="claude-opus-5-6",
    max_tokens=16000,
    messages=messages,
    context_management={
        "edits": [
            {
                "type": "compact_20260112",
                "trigger": {"type": "input_tokens", "value": 150000},
            }
        ]
    },
)
```

150,000 matches the default, and any replacement must be at least 50,000. Keep `max_tokens` at 16,000 or higher, because it also caps the summary and Claude Opus 5.6 writes long ones.